Gift ideas that fit one particular person, and not just anyone with the same hobby, depend on how precisely that person is described. A category like "Really into skincare lately" works but leaves a wide field. A concrete observation like "Just started using retinol and complains about dry winter skin" narrows it. Shoppers who ask Claude for present ideas should therefore share specifics, since its suggestions sharpen as the context becomes more detailed.